# From `sessions.create` to a deployment: what carries over and what changes

Developers who already start Claude Managed Agents sessions from their own code know most of what a scheduled deployment needs. A session is one run of an agent. A scheduled deployment (beta, header `managed-agents-2026-04-01`) is a stored bundle that creates a session autonomously each time its cron schedule fires, which suits jobs such as nightly triage or an hourly monitor.

**What carries over.** The deployment packages everything that a session needs: the agent, the environment, and optionally files, GitHub repositories, memory stores and vaults. Of these, `agent` and `environment_id` are required. Both accept the shapes that `sessions.create` accepts, so values from working session code can be reused as they are.

**What the deployment bundles on top.** A `schedule` says when to fire, and `initial_events` holds the events that kick off each run.

**What differs in `initial_events`.** The list must include at least one starting event, and only two types count as one: `user.message` and `user.define_outcome`. A deployment's list may also contain a `system.message`. That type is specific to deployments here, since a session's `initial_events` does not accept it.

**What to set while migrating.** New deployments should include `async_tools` with the value `{type: "enabled"}`. Each run's session then gets async tools, which change how a client answers calls, so any client code that answers calls for these sessions deserves a review during the move.

| Field | Role in a deployment |
|---|---|
| `agent`, `environment_id` | Required; same shapes as `sessions.create` |
| `initial_events` | At least one `user.message` or `user.define_outcome` |
| `schedule` | Recurring cron timing |
| `async_tools` | Set to `{type: "enabled"}` on new deployments |